A developer on a bank's research tooling team is reading through the file that defines the macro dashboard in the LSEG Financial Analytics Plugin. It lists which data to fetch and which figures to compute, and she wonders where the subject expertise for interpreting those figures is kept.

The `/macro-rates` command points to it by name: "See the **macro-rates-monitor** skill for domain knowledge on macro-rates analysis." In this partner-built plugin, part of Anthropic's anthropics/financial-services repository on GitHub, each command is backed by a corresponding skill, and macro-rates-monitor is the one that `/macro-rates` refers to.

So she has two places to read. The command file, `plugins/partner-built/lseg/commands/macro-rates.md`, holds the seven-step workflow and the output format for the dashboard. The macro-rates-monitor skill holds the domain knowledge on macro-rates analysis.